A message thread, the Anthropic Ruby SDK's beta object created with `client.beta.messages.thread` to keep a conversation on the server, does not copy the objects you pass to it. Edits to those objects can reach later requests, and that includes automatic resumes, the requests sent to continue a turn that stopped early. For that reason, give each user their own thread and their own objects.